# How to turn on Programmatic Tool Calling in the Anthropic Python SDK

Programmatic Tool Calling (PTC) lets Claude write code that invokes your tools from the code execution environment. These steps follow the Claude Cookbook tutorial of November 24, 2025, which uses Python 3.11 or higher, Anthropic Python SDK 0.72 or later, and `claude-sonnet-4-6`.

**1. Choose the tools.** A tool becomes callable from code execution when its definition gains an `allowed_callers` field. Opt in only tools that are safe to run programmatically and repeatedly.

**2. Build a PTC tool list.** Starting from `tools`, your existing list of tool definitions, make a deep copy, mark each tool and append the code execution tool. The loop below marks every tool, so narrow it if some of yours did not pass step 1.

```python
import copy

ptc_tools = copy.deepcopy(tools)
for tool in ptc_tools:
    tool["allowed_callers"] = ["code_execution_20250825"]

ptc_tools.append(
    {
        "type": "code_execution_20250825",
        "name": "code_execution",
    }
)
```

**3. Switch to the beta messages API.** PTC requests go through `client.beta.messages.create`, and `betas` has to include `"advanced-tool-use-2025-11-20"`.

**4. Send the request.** Here `client` is the Anthropic client and `messages` is the conversation so far. The variable `container_id` holds the ID of the code execution container. It begins as `None`, so the first request sends no container, and `extra_body` carries the ID once one is known.

```python
MODEL = "claude-sonnet-4-6"
container_id = None

response = client.beta.messages.create(
    model=MODEL,
    max_tokens=4000,
    tools=ptc_tools,
    messages=messages,
    betas=["advanced-tool-use-2025-11-20"],
    extra_body={"container": container_id} if container_id else None,
)
```